**Scope of top-level `usage`**

`usage`, read at its top level, is not a request-wide total in server-side fallback, the beta Claude API feature that retries refusals on another model. Its counts describe just the attempt that produced the returned message, and tokens from different models are never added together there. An earlier attempt that declined is absent from `usage.input_tokens` and `usage.output_tokens`, even if it was billed. The per-attempt record is `usage.iterations`, which is where each model's token counts are found.